**Q: I'm new to Claude Code. I installed the iMessage plugin but nothing seems connected. Did I miss a step?**

Probably the relaunch. Installation happens inside a Claude Code session (run `claude` first), and no environment variables are required:

```
/plugin install imessage@claude-plugins-official
```

Installing alone isn't enough, because the iMessage plugin's server won't connect unless Claude Code is started with the channel flag. Exit your current session and start a new one like this:

```sh
claude --channels plugin:imessage@claude-plugins-official
```

Once the new session is running, check that `/imessage:configure` tab-completes.